Priya runs a support bot for a furniture retailer and stores each conversation in her own database. To resume a chat, she has to rebuild the moment when Claude asked to look up an order, and so far she has pasted it in as plain prose. In the Claude API's beta Messages endpoint (POST `/v1/messages`), that moment has its own shape: the `tool_use` content block (`BetaToolUseBlockParam`), which records one call to a tool. It needs `type: "tool_use"`, an `id` string matching `^[a-zA-Z0-9_-]+$` (letters, digits, underscores and hyphens only), an `input` map with the arguments, and a `name` of 1 to 200 characters. Three more fields, `cache_control`, `caller` and `toolset_name`, are optional and can be left off.

```json
{
  "type": "tool_use",
  "id": "call_order_17",
  "name": "lookup_order",
  "input": {"order_number": "F-2291"}
}
```